Ravi manages a hotel concierge app and is estimating how many requests one guest question needs when it involves two lookups, such as weather and local time.

Parallel tool use in the Claude Messages API lets Claude ask for several tools in one turn. In the recorded Python run of the Claude Cookbook batch tool notebook (March 5, 2025), `claude-sonnet-5-5` was asked "What's the weather and time in San Francisco?" and requested `get_weather` and `get_time` together. The client returned both outputs as `tool_result` blocks in one user message, and the model answered in a single follow-up: "In San Francisco, CA, it's 12:32 PM, and the weather is sunny and 72°F."

That was two requests in total. On other prompts or models the calls may come one at a time, costing an extra round trip per call. An optional `batch_tool`, which wraps several invocations, is meant to discourage that.